**Q: I just moved in-house and inherited all the hiring, firing and contractor questions. Which Claude for Legal commands cover those?**

Look at the employment-legal plugin in Anthropic's Claude for Legal, and run `/employment-legal:cold-start-interview` first so that it learns your jurisdictions and escalation rules. For a new hire, `/employment-legal:hiring-review` reviews the offer letter and restrictive covenants. For a departure, `/employment-legal:termination-review` reviews the termination with high-risk flag detection. A proposed engagement goes to `/employment-legal:worker-classification`, which classifies it against the state test. General questions go to `/employment-legal:wage-hour-qa`, a jurisdiction-aware Q&A on wage/hour and employment matters. The results are drafts for attorney review, not legal advice.